When community members' concerns reach MCP's Core Maintainers through the Governance Working Group, they arrive as advice only, agreed by the group's consensus and carrying no binding force. Guidance on onboarding and on mentorship culture and practice works differently: the Model Context Protocol's Governance Working Group can settle those docs by its own consensus, with no further approval step.